Tool guidance in the prompt is a second lever, alongside a higher effort setting, for increasing how much Claude Opus 4.8 uses its tools. (Effort is the parameter that balances intelligence against token spend.) The guidance should explicitly instruct the model about when to use its tools and how to use them properly. As an example, if web search tools go unused, the prompt should clearly describe why the model should search and how.